A senior backend engineer remembers her last venture, where weeks went to learning unfamiliar tools and getting separate services to work together before any customer saw a feature. A friend with no technical background now proposes starting a company, and she wonders whether that old barrier still decides who gets to build.

Anthropic's "The Founder's Playbook: Building an AI-Native Startup" argues that it no longer does. The playbook says AI has eradicated the once-steep learning curves involved in integrating the tools, platforms and systems needed to bring an idea to life, and it notes that even experienced technical founders faced those curves. From this it draws what it ranks as AI's foremost effect: AI has "above all leveled the playing field around who can launch a startup or build a product." By that argument, the integration hurdle has fallen for the engineer and her friend alike.